The competitive-brief skill in Anthropic's product-management plugin says to look for four kinds of positioning gaps and opportunities. Unclaimed positions are value propositions that matter to buyers but that no competitor owns. Crowded positions are claims every competitor makes that have lost meaning. Emerging positions are new value propositions driven by market changes such as AI, remote work or compliance. Vulnerable positions are claims that competitors make but cannot fully deliver on.